For an agent to open its input at `/mnt/session/uploads/data.csv` in Claude Managed Agents (beta), the session must be created with a `mount_path` of `/data.csv`, since the path is rooted under the uploads directory. The entry also states its type and the ID of the file uploaded through the Files API:

```python
{"type": "file", "file_id": file.id, "mount_path": "/data.csv"}
```

In the Python SDK, pass that entry to `client.beta.sessions.create()` together with `agent` and `environment_id`. The argument that holds it is the `resources` array, written `Resources` in C# and Go.